A revoked certificate authority (CA) stops working for a Claude Enterprise MCP tunnel without delay. Each install of the tunnel stack that still relies on that CA has its requests fail immediately. Two actions end the outage: an Owner adds the same CA again, or you replace the CA on the affected install. Until one of them happens, the requests keep failing. For that reason, print every install's CA fingerprint ahead of a revocation request. On a release before 3.0.0, ask your Anthropic account team for the fingerprint, and revoke no certificate until then.